Up to an hour for the whole call, with 180 seconds for the server's answer: these were the limits that Claude Desktop v19.56994.1 reported on 2026-12-22 for calls in the Claude tab to MCP servers that exchange files. Time spent waiting for the user to approve and time spent transferring files no longer used up the 180 seconds. This way of counting applied when the administrator had not set the managed key `mcpToolTimeoutSec`.